# True or False: Five Statements About Anthropic Go SDK Request Structs

Judge each statement about building Claude API requests in Go, then read the verdict.

**1. The SDK returns an error when a required body field is left unset.**
False. It performs no such check on required body or query fields, so what happens depends on the field's type.

**2. Forgetting `Model` and forgetting `MaxTokens` on `MessageNewParams` have the same effect.**
False. `Model` is a string enum tagged `omitzero`, so the request goes out without it. `MaxTokens` is sent as `0`, and the API can accept that and reply with no output.

**3. A required field is always transmitted.**
False. That holds for required primitives and required `time.Time`, which are tagged `api:"required"` without `omitzero`. Maps, slices, string enums and other structs are dropped at their zero value even when required. These rules come from the `omitzero` behavior of `encoding/json` in Go 1.24+.

**4. An optional integer can be sent as zero.**
True. A `param.Opt[T]` field is transmitted only when set, and `anthropic.Int(0)` counts as setting it.

**5. A field nested inside a request union can be changed without rebuilding the union.**
True. A request union is a struct whose `Of`-prefixed fields hold the variants, and its methods return a pointer to a subproperty if one is present. With an illustrative `AnimalUnionParam` named `animal`, whose cat has an owner and an address, the calls chain, and a nil check comes before the write:

```go
if address := animal.GetOwner().GetAddress(); address != nil {
	address.ZipCode = 94304
}
```